Adding `budget_tokens` to a `thinking` object whose type is `"disabled"` makes the Claude API reject the request. The same happens with `display` or `block_binding`, and with the type `"between_tools"`, which Claude Sonnet 5.5 takes to turn thinking off. Stripping the object down to its `type` field, as in `{"type": "between_tools"}`, resolves the problem. The 400 error to look for follows the pattern "thinking.{type}.{field}: Extra inputs are not permitted".